**Q: We have regulars who just stopped coming around. What schedule does the outreach-composer skill in Anthropic's Small Business plugin suggest for reaching back out to them?**

The skill's sequence for re-engaging a quiet customer is three messages over four weeks. On day 0, acknowledge the gap honestly and make no pitch, staying within 90 words. On day +10, tell the customer what has changed since they were last around, such as a new service, new hours, or a new capability, within 80 words. On day +28, give a specific, time-bound reason to come back, within 70 words. Each word count is an upper limit rather than a length to aim for.